`asFile()` and `asGitHubRepository()` unwrap entries of a Managed Agents session's resource list in the Anthropic Java SDK's beta API. Each entry is a discriminated union, a value that holds one of several variants, so the matching `isFile()` or `isGitHubRepository()` check comes first. Either variant exposes `id()` and `_type()`.

```java
var listed = client.beta().sessions().resources().list(session.id());
for (var entry : listed.data()) {
    if (entry.isFile()) {
        var fileResource = entry.asFile();
        System.out.println(fileResource.id() + " " + fileResource._type());
    } else if (entry.isGitHubRepository()) {
        var repoResource = entry.asGitHubRepository();
        System.out.println(repoResource.id() + " " + repoResource._type());
    }
}
```